An analyst automating weekly bug triage wants to hand Claude Code a description of a data shape. She hand-types that description, passes it on the command line with the `--json-schema` flag, and the command stops with:

```
Error: --json-schema is not a valid JSON Schema
```

Claude Code's `--json-schema` flag requires a valid JSON Schema, the standard format for describing the structure of JSON data. An invalid value produces this command-line error. The message concerns the schema she passed to the flag, so rewording her prompt will not clear it. She should review the value given to `--json-schema`, correct it until it is a valid JSON Schema, and run the command again. A sample record showing the data she has in mind works only if it also happens to be a valid schema.